**One header separates the review role's two write paths**

A review case can be uploaded to `review-cases/*` without `If-None-Match`, while an upload to `review-summaries/*` or `review-notices/*` has to carry that header. The other terms match in the Enterprise Frontier Safeguards (EFS) Terraform file for Amazon S3: the write asks for SSE-KMS (`aws:kms`), names the bucket key's ARN, and comes from an `aws:SourceIdentity` that is not `anthropic-efs-review-removal`. Anyone reading the review-only copy finds the case rule under `ReviewWritesCasesNamingTheKey` and the stricter rule under `ReviewCreatesSummariesAndNotices`.